When editing a key policy for a customer-managed encryption key (CMEK) that is already in use on Claude Platform on AWS, check every list against the current attachments. If the key serves three workspaces, all three belong in each list, whether it holds compartment IDs or workspace ARNs. The other rule for these policies concerns network conditions: avoid any IP-based restriction.